**Fixing borderline cases in the Claude Cookbook content policy enforcement pipeline**

The content policy enforcement pipeline from the Claude Cookbook uses an extraction schema whose field descriptions double as instructions for Claude's extraction step. When a borderline sample produces inconsistent verdicts, the fix is to sharpen the description of the field involved and run the labeled-sample evaluation again. The compiled rules and the rule engine stay untouched. Handled this way, prompt engineering has a narrow and measurable effect: one field, one description, one number in a table.